**Q: Some of our platforms answer in paragraphs, like a chat assistant, and they often skip half of what you asked. How many times is Claude supposed to go back and ask again when it's building an alts brief?**

Once at most. In Anthropic's Claude for Financial Advisors plugin, the alts-brief skill covers an inline read (one Claude finishes itself after the subagent dispatch didn't deliver) of a platform that answers in prose. Claude asks one question naming every field. If fields are left out and the answer returned a session or conversation id, it asks once more on that id, naming only those fields. With no id, it asks nothing further. A new conversation, two questions at once in one conversation and a second follow-up are all ruled out, so a still-unstated field is not available. A platform's provider file can override these counts.